**After a key exists, what can code do with it?**

Once someone has created an API key in the Claude Console, a script can look it up, rename it, or change its status, which suits tasks such as auditing an organization's keys. The script can't take the step before that and bring a key into existence, since new keys are made in the Console. The interface that offers these read, rename and status operations on existing keys is the Admin API on Claude Platform.